Both `web_fetch` and `web_search`, the web tools in the Claude Managed Agents agent toolset, have an `enabled` setting that should follow the job description. Setting it to true on either tool is justified only when the job as described needs the web. An agent that is general-purpose or open-ended keeps both tools disabled. A developer who builds such an agent for someone else should tell that user how to switch web access on.